**Q: We may move from the direct Claude API to Amazon Bedrock next quarter. Does resubmitting refused batch requests drop to beta or preview status over there?**

It doesn't. Anthropic marks retrying refused batch requests as stable on Amazon Bedrock and on Amazon Bedrock (bedrock-runtime), the same status it has on the Claude API. The pattern in question is collecting the refusals from a finished Claude Message Batch and sending them to another model.

Seven platforms carry the stable status in total:

- Claude API
- Amazon Bedrock
- Amazon Bedrock (bedrock-runtime)
- Claude Platform on AWS
- Claude Models on Google Cloud (Anthropic managed)
- Claude Models on Google Cloud (Google managed)
- Microsoft Foundry

Claude Platform on AWS is its own entry, listed apart from the two Bedrock ones, and it is stable as well.